**Do Microsoft Foundry and Claude Platform on AWS each need a special gateway format for Claude Code?**

They have separate base URL variables, so I figured each has its own wire protocol. I also guessed that the AWS one uses Bedrock's API.

Neither guess is right. Both Microsoft Foundry and Claude Platform on AWS implement the Anthropic Messages format. Claude Code does reach them through dedicated variables, `ANTHROPIC_FOUNDRY_BASE_URL` for Foundry and `ANTHROPIC_AWS_BASE_URL` for Claude Platform on AWS, but an LLM gateway in front of either one implements Anthropic Messages.

One extra rule applies to Claude Platform on AWS: every request to that platform must carry the `anthropic-workspace-id` header, so the gateway has to forward it in addition to the headers that the Anthropic Messages format already requires.